Marcus allowed his company's entire GitLab server for plugin catalogs with one `hostPattern` entry in `strictKnownMarketplaces`. He also turned on `allowManagedPermissionRulesOnly`. The team's linting plugin installs fine in Claude Code, but it prompts for tools that its skills pre-approve in their `allowed-tools` field.

In Claude Code v2.1.284 or later, a marketplace in managed settings is exempt from that rule if it is declared in `extraKnownMarketplaces`, or if a `strictKnownMarketplaces` entry other than a `hostPattern` or `pathPattern` entry matches it. His pattern permits the marketplace but grants no exemption. He can add an exact entry to the allowlist:

```json
{ "source": "git", "url": "https://gitlab.example.com/tools/plugins.git" }
```

The value must match the URL that the marketplace was added with. Declaring the marketplace in the managed `extraKnownMarketplaces` works as well. Entries that an embedding host supplies as parent settings don't count toward the exemption.